**Can I hand a tracer provider to the Claude API client in C#?**

No setting exists for that in the Anthropic C# SDK. A developer who looks on `AnthropicClient` for a place to pass an OpenTelemetry tracer provider, the object that gathers spans, will not find one. The link is made from the provider's side instead, and the SDK's spans are delivered to each provider that has subscribed. Subscribing means calling `AddSource` with `com.anthropic.sdk.csharp*` on the provider's builder.

```csharp
Sdk.CreateTracerProviderBuilder()
    .AddSource("com.anthropic.sdk.csharp*")
```